While prototyping a travel itinerary planner with the OpenAI Python SDK, a developer adds `extra_body={"thinking": {"type": "adaptive"}}` to her Claude request and gets a 400 error.

The OpenAI SDK compatibility layer, which lets OpenAI clients call the Claude API, rejects `{"type": "adaptive"}` as a `thinking` value. On Claude 5 and later models and Claude Mythos Preview she drops the field, because thinking is on by default. On other models she sends the `enabled` form:

```python
extra_body={"thinking": {"type": "enabled", "budget_tokens": 2000}}
```

Some models refuse `enabled` in the native Claude API. For those, the layer turns `enabled` into adaptive thinking. The request still has to carry `budget_tokens`, yet on those models the number does nothing, so raising or lowering it is no way to tune the planner.